A conference app turns speaker abstracts into schedule cards. To make parsing easy, the developer ends the prompt to `claude-opus-5` with "Return only JSON with room, time and topic." The cards fill in, but the link from each card to its abstract is mostly absent.

The abstracts are sent to the Claude Messages API as `search_result` blocks, the content blocks that let Claude cite supplied documents, and each has `"citations": {"enabled": true}`. That setup is correct, so the output instruction is the thing to check. If a prompt asks for only JSON, the response might contain few or no citations, even with citations switched on.

Ordinarily, citations appear automatically on the text blocks that draw on the supplied content, with no special prompting. Where the app needs attribution, the developer can drop the JSON-only demand and ask a plain question, such as "Where and when is the robotics talk?"